**Delegation in AI Fluency for Creative Work**

Delegation, as taught in Claude Academy's AI Fluency for Creative Work course, is made up of three components that are applied in a set order. Problem Awareness comes first and asks you to be clear on the problem you are actually solving. Platform Awareness is second and concerns understanding the tool. Task Delegation is third and assigns the work. The course's Delegation and Diligence lesson asks learners to apply all three components to a real project.